**I've been looking for memory sync settings in my self-hosted environment's `config`. All I see is `type`. Where are they hiding?**

They belong to the worker, not the environment. For Claude Managed Agents, `{"type": "self_hosted"}` is the whole environment config. Memory store syncing is controlled by two options on `EnvironmentWorker`, the SDK class that runs tools on your infrastructure: the sync interval, and delete propagation (whether local deletions reach the store).

Where you set them depends on the SDK language:

- **Python:** the `EnvironmentWorker` constructor or the `client.beta.environments.work.worker()` factory, as `memory_sync_interval` and `memory_sync_deletions`.
- **TypeScript:** the options object, as `memorySyncIntervalMs` and `memorySyncDeletions`.
- **Go:** `environments.EnvironmentWorkerOptions`, as `MemorySyncInterval` and `MemorySyncDeletions`.

Left alone, the interval is 15 s and deletions are `"enabled"`.